**Diagnosing an HTTP 400 when deleting a skill version in the Claude API**

If a request to delete a skill version fails with HTTP status 400, the response body can carry a specific code at `error.details.error_code`. Beyond the general HTTP errors that every Claude API method may return, two values of that field are listed for this operation: `organization_on_hold` and `claude_code_key_creator_not_member`. The operation in question is the Delete Skill Version endpoint, called as `DELETE /v1/skills/{skill_id}/versions/{version}`.